**Q: I've blocked out time this afternoon to set up the `ai-governance-legal` plugin and I'd hate to be hunting through folders halfway through. What should I gather beforehand?**

Setup for the AI Governance Plugin in Anthropic's claude-for-legal repository runs through this command:

```
/ai-governance-legal:cold-start-interview
```

The plugin's README advises having four things ready, if they exist: your AI or acceptable use policy, one prior impact assessment, your key vendor AI agreements, and a model inventory or approved tool list.

The advice is conditional, so it applies to whichever of those documents your organization already has. After interviewing you, the plugin reads the seed documents you provide to learn your team's real positions and house style.